**Claude apps gateway sign-in and settings approval in Claude Code**

A Claude apps gateway sign-in gives Claude Code one stored approval of delivered settings per gateway. The security approval dialog, which asks the user to accept settings such as hooks and shell commands, returns when the settings that require approval change, when the user signs in to a different gateway, or when the user accepts a new certificate for the same gateway. A loopback development gateway reached over plain HTTP is an exception: nothing is saved for it, so each sign-in brings the dialog up again.